**Q: For the builder brief exercise in Claude Academy's "AI Fluency for builders", do I just open Claude and start chatting?**

Not yet. The builder brief, a reusable context document you give AI when a project starts, begins with self-reflection that you write down before opening any AI tool. Part I of the exercise asks:

- What are you building now or planning to build? Name the product, the users and the problem it solves.
- What is your role, and what are you personally responsible for shipping?
- Where do you already use AI? Where have you avoided it, and why?

A fourth item has you complete a sentence about what AI could handle for you. Claude or another AI assistant comes in during Part II, where you share these answers.